Developers running sessions in self-hosted sandbox environments do not have to send work-item heartbeats themselves. The SDKs and CLI provide a pre-built environment worker that orchestrates those sessions and makes the heartbeat call on its own. In the Claude API's beta Environments API, that call is listed for reference under the name Record Heartbeat, with this method and path:

```
POST /v1/environments/{environment_id}/work/{work_id}/heartbeat
```